Claude can change a script or Docker Compose file and afterward execute it through a command that is exempt from Claude Code's Bash sandbox. The edited content then runs with none of the sandbox's write or network limits, and your permission rules and permission mode may approve it silently. To limit this exposure, exempt no more than the program requires: each pattern you add to `sandbox.excludedCommands` in `~/.claude/settings.json` should be the narrowest one that works.